**Why an MCP server may receive a mix of arguments from different branches**

A Model Context Protocol (MCP) server can't assume that calls from Claude Code respect the alternatives in its tool's input schema. It receives whichever arguments Claude chose and should keep checking their combination server-side. The cause is a rewrite: to keep the tool usable, Claude Code flattens every branch's properties into a single object, because the Claude API refuses the original form. In some cases, such as when no acceptable schema can be built, the tool is skipped instead. The form that triggers this handling is a root-level combinator, meaning `anyOf`, `oneOf`, or `allOf` at the schema's top level.